For customer records in QuickBooks Online, Claude can be given the tools `create_customer` and `deactivate_customer`, and for tax codes, `create_tax_code_with_rates`. More general work is covered by a group of generic entity tools named `batch_entity_operations`, `create_entity`, `delete_entity` and `describe_entity`. These seven tools appear in the tool list of Meridian Connector for QuickBooks, a plugin on the Claude marketplace.